**Our procurement lead asked me to find the general availability announcement for EFS and the separate contract that goes with it. Where is it?**

Your procurement lead is working from a mistaken premise about the release stage. Enterprise Frontier Safeguards (EFS) is in beta, so it should be recorded as a beta offering rather than a generally available one. As for the paperwork, EFS is available under your agreement with Anthropic. The terms named as examples of that agreement are the Internal use only terms, the Commercial Terms of Service (https://www.anthropic.com/legal/commercial-terms), and the Service Specific Terms (https://www.anthropic.com/legal/service-specific-terms). Those are the documents to point procurement toward when they review how your organization can use EFS.